**Reference: Attentive MCP server tools by verb**

The Attentive MCP server connects an Attentive account to Claude and other AI assistants. Its listed tools, which include those below, are named with a verb followed by an object, so they can be grouped by action.

**Create and add**
```
create_campaign
create_campaign_message
create_campaign_message_group
create_journey
create_journey_draft
add_journey_node
create_segment
create_email_template
create_short_link
generate_copy
```

**Get**
```
get_campaign
get_campaign_message_group
get_campaign_metrics
get_journey
get_email_template
get_email_branding_styles
get_creative
```

**Delete and archive**
```
delete_campaign
delete_campaign_message
delete_campaign_message_group
delete_journey
delete_journey_node
archive_journey
delete_segment
```

Read by object instead, nine of these names concern campaigns, reaching from the campaign itself to its message groups, messages and metrics. Seven concern journeys, Attentive's automated flows, and among them archiving and deleting are distinct tools: `archive_journey` and `delete_journey`. The remaining eight serve segments, email, copy and links.

Segments show how tool names relate to a described feature. A segment is an audience defined by the account's subscriber and product attributes. Attentive's marketplace listing says users can create segments, update them, and check how large they are before sending, and `create_segment` and `delete_segment` are the segment tools named above. In the same way, `generate_copy` and `create_short_link` correspond to drafting copy and making tracked short links, while `create_email_template`, `get_email_template` and `get_email_branding_styles` concern email templates and their branding.